An operations analyst, Dolores, is building a spreadsheet of her company's Anthropic Workspaces from Terraform output and needs to know which columns she can fill.

The `anthropic_workspaces` data source in the Anthropic Terraform provider returns a list called `items`, and each entry describes one Workspace through ten read-only attributes: `archived_at`, `compartment_id`, `created_at`, `data_residency`, `display_color`, `external_key_id`, `id`, `name`, `tags` and `user_profile_id`. Most are strings, but `tags` is a map of strings and `data_residency` is a nested object with its own attributes. All ten are read-only, so the data source reports these values and Dolores cannot set them there. For a simple two-column lookup she can map each `id` to its `name`:

```hcl
data "anthropic_workspaces" "all" {}

output "names_by_id" {
  value = { for w in data.anthropic_workspaces.all.items : w.id => w.name }
}
```